Pointing Claude Desktop on 3P at a VPC endpoint or a gateway proxy for Bedrock takes a URL made of `https://`, the host name and any path the host requires. Amazon's Bedrock Mantle hosts are one case where a path is needed: add `/anthropic`. The URL goes into a string setting supported from version 1.2581.0, which the app calls "Bedrock base URL" and managed configuration calls `inferenceBedrockBaseUrl`.